A developer of a purchasing agent breaks out of the tool loop when the assistant asks to place an order she wants to review. The reply had also stopped early. She starts the loop again, and the order goes through.

In the Anthropic Go SDK, a tool runner that resumes a turn on a message thread (beta; resuming needs the `resumption-2026-10-08` beta and `Resumption` enabled) also runs the turn's earlier tool calls. Those calls are not in the message the runner returns, and they include ones an earlier runner stopped at with `break`. To choose which calls run, she finishes the turn with `Send` instead of a new runner, then answers its calls in `thread.Messages()` herself.

```go
finished, err := thread.Send(ctx, anthropic.BetaMessageThreadSendParams{})
```